`deepeval` is one of three skills in the DeepEval plugin for Claude, and it shares its name with the plugin. The marketplace listing describes it as the "DeepEval evaluation workflow for AI agents and LLM applications." Its description also states when it should trigger: when the user wants to evaluate or improve an AI agent, a tool-using workflow, a multi-turn chatbot, a RAG pipeline or an LLM app.